**Q: The machines behind our Claude Code self-hosted runner don't have the GitHub CLI installed. Is there any way for sessions to call GitHub's API without it?**

There is, under specific conditions. Claude Code 2.1.287 (October 1, 2026) gave the self-hosted runner a built-in `gh api` command. It applies to sessions that use Anthropic-managed git, on macOS and Linux machines where the GitHub CLI is not installed. The built-in is REST only. Version 2.1.288 (October 2, 2026) improved it further: a refused `gh` command began printing its `gh api` equivalent, `--paginate` began following every page of a repository's lists, and a nested `claude` no longer removed the built-in.